Prompt wording controls which kind of literature map Claude draws from a set of attached papers. A request like "who's agreeing with who and where the disagreements are" asks Claude to cluster the papers by argument, and that clustering is what yields tension lines, the links marking where camps disagree. A plain request such as "organize these papers" tends to return a topic tree instead.